**Q: Cell cycle seems to be muddying the biological signal I care about. What are my options in a scanpy analysis?**

Use cell cycle scoring. The scverse QC guidelines in the single-cell-rna-qc skill of Anthropic's bio-research plugin recommend it when cell cycle effects confound the biological signal, and the tool they name is scanpy's `score_genes_cell_cycle`. Scoring allows you to regress out cell cycle phase or otherwise account for it in the analysis. The recommendation is conditional on that confounding, unlike doublet detection, which the guidelines always recommend for droplet-based data. Cell cycle scoring is one of the advanced steps that the skill's QC workflow does not include.